Noticing a process called cloudflared on the server, a beekeeping-supply retailer's new engineer gets curious: when Claude looks up stock levels, what does Cloudflare actually see?

Cloudflare provides the outbound transport for MCP tunnels on Claude Platform and acts as a subprocessor for this research preview. Request and response payloads for your Model Context Protocol (MCP) servers are unreadable to it, because your proxy terminates inner TLS using a certificate that only you hold. The stock queries and their answers cross Cloudflare's network encrypted.

Four kinds of connection metadata do reach Cloudflare:

- the egress IP address of the host running cloudflared, Cloudflare's open-source tunnel connector
- a cloudflared host fingerprint
- connection timing and byte-volume
- the `*.tunnel.anthropic.com` subdomain assigned to the tunnel

Anthropic's agreement with Cloudflare restricts how Cloudflare may use this telemetry.